**Pricing page as the home of prompt caching rates**

Claude Platform's Pricing page, https://platform.claude.com/docs/en/about-claude/pricing, publishes prompt caching rates for Claude models as part of the full price list. Caching has its own line items. On Claude Opus 5.5, for instance, a 5m cache write costs $5 / MTok (per million tokens), a 1h cache write $8 / MTok and a cache read $0.20 / MTok. Those numbers describe that model only, because the price of a cache read differs by model.